A freelance bookkeeper wants to connect her AI application to a local helper program, and she is uneasy that a setup link might ask for more control over her computer than she meant to give. If the application is a Model Context Protocol (MCP) client with one-click local server installation, SEP-1024 applies. This Final proposal, created 2025-07-22, requires the client to show the full install command and all its arguments in a consent dialog before running it. SEP-1024 says this helps against privilege escalation, because users can spot commands that request elevated privileges and reject them. She reads the command, and if it asks for elevated privileges she doesn't want to grant, she cancels; the client must not proceed without consent. Obfuscated commands can still look legitimate. SEP-1024 is a historical record, so the current MCP specification is authoritative.